When an agent runs a bash command, edits a file or executes code in Claude Managed Agents (beta), that activity happens inside a container provisioned for the current session. The loop that drives the agent lives elsewhere, on Anthropic's orchestration layer. The rule for telling the two apart is simple: tool execution belongs to the per-session container, which is the agent's workspace, and the agent loop belongs to the orchestration layer.